**Folder rules that show up anyway**

Nadia, a game developer, set `omitClaudeMd` on a custom Claude Code helper so it would start without her project's instruction files. While it edits files in the `shaders/` folder, it follows the conventions written in that folder's own `CLAUDE.md`, and she thinks the setting didn't take.

The setting is working as designed. `omitClaudeMd` launches a subagent, a delegated assistant with its own context, without the user, project, and local CLAUDE.md files. A subdirectory's `CLAUDE.md` and matching path-scoped rules still load when the subagent works with files there. The same holds for the built-in Explore and Plan agents, which also start without CLAUDE.md files. Nadia can expect instructions tied to `shaders/` to reach any of these subagents once they work with files in that folder.